Ravi is a solo developer with an Anthropic API key in his shell environment. He uploaded a test revision of a skill by mistake and wants to remove it from the terminal right now, without writing a program.

One curl command against the Claude API does it. The endpoint is Delete Skill Version, from the beta API reference, and the host is `api.anthropic.com`:

```bash
curl https://api.anthropic.com/v1/skills/$SKILL_ID/versions/$VERSION \
    -X DELETE \
    -H 'anthropic-version: 2026-10-21' \
    -H "Authorization: Bearer $ANTHROPIC_API_KEY"
```

`-X DELETE` sets the method, and the API key travels as a bearer token in the `Authorization` header. Ravi sets `SKILL_ID` to the skill's identifier and `VERSION` to the version ID, since this command sends no `skills-2025-10-02` beta header. A 200 response with `"type": "skill_version_deleted"` tells him it worked.